The `Agent` parameter of `client.Beta.Sessions.New` in the Anthropic Go SDK is a reference to an agent that Claude Managed Agents already holds. It does not create one. The agent object, which carries `Model`, `System` and `Tools`, comes from an earlier call to `client.Beta.Agents.New()`, and the session points back to it.

```go
agent, err := client.Beta.Agents.New(ctx, anthropic.BetaAgentNewParams{
    Name: "Coding Assistant",
    Model: anthropic.BetaManagedAgentsModelConfigParams{
        ID: "claude-opus-5-6",
    },
    System: anthropic.String("You are a helpful coding assistant."),
})
if err != nil {
    panic(err)
}

// Value for the session's Agent parameter
agentRef := anthropic.BetaSessionNewParamsAgentUnion{OfString: anthropic.String(agent.ID)}
```